A plugin author notices that the records his Claude Code plugin builds up need a home that a new version will not wipe. His plugin also ships an agent, and he wants to limit how long it runs and keep some tools away from it.

Claude Code 2.1.78 added the `${CLAUDE_PLUGIN_DATA}` variable for plugin persistent state that survives plugin updates, so his records belong there. When a user runs `/plugin uninstall`, Claude Code prompts before deleting that data.

For the agent, the same release added frontmatter support, meaning settings in the metadata at the top of the agent's file. Plugin-shipped agents can declare `effort`, `maxTurns` and `disallowedTools`, so he sets the turn cap and the excluded tools there.